One hour is the most time the Claude API spends on a single request, and 15 minutes is the lowest that this ceiling can be set. The ceiling is called the server timeout. A developer who wants the shortest setting sends the Resumable Messages beta header, `resumption-2026-10-08`, and puts this at the top level of the request body:

```json
"server_timeout_minutes": 15
```

Any whole number of minutes between 15 and 60 is valid for `server_timeout_minutes`, and omitting the field leaves the 60-minute default in place.